To narrow a Claude Compliance API Artifact listing to particular owners, first collect user IDs from `GET /v1/compliance/organizations/{org_uuid}/users`, then pass no more than 200 of them to `GET /v1/compliance/apps/code/artifacts` as `user_ids[]`. To narrow it to particular organizations, collect IDs from `GET /v1/compliance/organizations` and pass at most 500, in `org_...` or UUID form, as `organization_ids[]`.

```bash
curl -G https://api.anthropic.com/v1/compliance/apps/code/artifacts \
    --data-urlencode "user_ids[]=user_01WxYzAbCdEfGhJkMnPqRsTu" \
    -H 'anthropic-version: 2026-10-21' \
    -H "Authorization: Bearer $ANTHROPIC_COMPLIANCE_API_KEY"
```